**Removing JSON quotes from a string in `ant` output**

A string picked out of a Claude API response is easier to reuse in a shell without quotation marks around it. Users of `jq` get that with `jq -r`, and the `ant` CLI has a matching flag, written `-r` or `--raw-output`.

```bash
ant models retrieve --model-id claude-opus-5-6 --transform id -r
```

Here the GJSON path `id` selects the field, and the flag drops the quotes. It is separate from `--format raw`, which prints the response body's raw JSON bytes.